**`model.predict` on a trained resolVI model**

`model.predict` returns refined cell type predictions from a trained resolVI model, the semi-supervised spatial method in scvi-tools. Its `soft` argument sets the output: `soft=True` returns probabilities and `soft=False` returns labels. The scvi-tools skill in Anthropic's bio-research plugin calls it both ways with `num_samples=3`, saves the labels in `adata.obs["resolvi_celltype"]`, and plots them with squidpy.

```python
cell_type_probs = model.predict(adata, num_samples=3, soft=True)
cell_type_labels = model.predict(adata, num_samples=3, soft=False)

adata.obs["resolvi_celltype"] = cell_type_labels

sq.pl.spatial_scatter(adata, color="resolvi_celltype")
```